**Tool description placement of the Agent Skills catalog**

Tool description placement embeds the Agent Skills catalog, the list of available skills and their descriptions, in the description of a dedicated skill-activation tool such as `activate_skill`. The system prompt stays clean, and discovery is naturally coupled with activation because the list of skills sits on the tool that loads them. For an agent that has such a tool, this is cleaner than a system prompt section. Both placements work, and the system prompt remains the simpler and more broadly compatible of the two.